Separate self-hosted Claude Managed Agents deployments, such as one per tenant, also have to be kept apart in the supporting services they use. In a secret manager, that means keeping one deployment's secrets apart from another's. At a model gateway, the deployments are told apart by a header value unique to each, with `x-tenant-id` as an example name, and you configure that header under `inference.headers`.